**I've shipped a few SDK integrations, and I normally attach listeners before connecting to anything. Does the Zoom plugin's Video SDK guidance for Unity also have event handlers in place ahead of the join?**

Yes. The plugin's Unity Lifecycle Workflow document puts initialization and event binding ahead of joining. Its flowchart goes from "Initialize Unity wrapper" to "Bind SDK events" and then to "Join session." The numbered operational sequence merges the first two into a single step, "Initialize SDK wrapper and event handlers," which falls after the token request to the backend and before the join. By the time your app enters the session, the wrapper exists and its handlers are bound to the SDK's events.